**Workers, client applications, and automated sync: when each returns**

Your own workers and the applications that call a self-hosted Claude Managed Agents server are stopped before its database is restored, and they return at different times. Workers restart once workspace retention has been set to `0`. Applications wait longer, until a session with an agent that isn't paused has run a command. Automated sync in a tool such as Argo CD comes back last, when everything is running and the tool's source matches what you deployed. Left on, it can undo your changes and restart what you stopped.